**Which number wins when both exist?**

*If our Claude organization allows 4000 requests per minute and a workspace overrides it to 1000, does `include_inherited=true` give me both rows to choose between?*

You get one row, and it carries the override: `value` 1000, with 4000 in `org_limit`. Within a group's entry, the Rate Limits API lists each limiter type once. A type is included when the organization has a value for it on that group or when the workspace overrides it. Types with no stored override show the organization's value, so the same entry can hold an overridden `requests_per_minute` next to an inherited `output_tokens_per_minute`.

One caution: an override above the organization's limit for the same limiter type is stored as sent, but the API enforces the lower of the two. Compare `value` with `org_limit` to catch that case.